Claude Sonnet was the model that the Figma team identified as its breakthrough moment. According to Anthropic's case study, which does not attach a version number to this statement, it marked the point at which code generation became good enough to enable the team's vision for Figma Make, the Figma product that creates interactive prototypes or apps from descriptions or existing designs.